**I need tooltip text for `passed`, `matches_profile`, `exceeds_baseline` and `review` in our Security posture dashboard (Compliance API). They sound like four shades of "fine". Are they?**

Three of them are. Each of these statuses belongs to an automatic control and compares its current value with the recommended value:

- `passed`: the current value meets the recommendation.
- `matches_profile`: it equals the recommendation.
- `exceeds_baseline`: it is stricter than the recommendation.
- `review`: it is looser than the recommendation.

The first three are rated `passed`. The fourth is a failure in spite of its name: `review` has `rating` `failed`, and the Security posture page shows it as Failed. Keep it apart from `review_due`, which is an unrelated attestation `state` meaning that the attestation's end date has come.